**Worked example: one wallet holding ETH on two chains**

Consider an EVM wallet that TRES Finance records as holding 0.00956 ETH on Ethereum and 0.001168 ETH on Arbitrum. The `tres-asset-balance-validation` skill, from the TRES Finance plugin for Claude Code, instructs Claude to compare it with DeBank as follows.

First comes type conversion. The `amount` field arrives from TRES as a string, so it is always cast with `float()` before any calculation.

Matching follows. ETH is a native token, and native tokens such as ETH and BNB are matched per chain first, using DeBank's `chain` field mapped to TRES platforms. The Ethereum balance is paired with DeBank's `chain: "eth"` entry and the Arbitrum balance with `chain: "arb"`, which yields two comparison rows. The two balances would be aggregated only as a fallback, if DeBank returned fewer ETH entries than TRES.

For each row, fiat values use DeBank's token price on both sides:

```python
tres_amount = float(balance['amount'])
price = debank_token['price']  # single source
tres_fiat = tres_amount * price
debank_fiat = debank_amount * price
delta_fiat = abs(tres_amount - debank_amount) * price
```

Suppose the wallet also holds a token with a null price. It gets no row, because the price filter excludes tokens with `price < $0.01` (zero-price, null or micro-cap) from all reports.

Both ETH rows land in the regular tokens table of the wallet's card. Each one shows the symbol, the chain, the TRES amount with fiat, the DeBank amount with fiat, the delta % with fiat delta, and a status badge. Had the wallet held DeFi positions, they would sit above that table in the purple-themed DeFi Positions box, marked with a purple dot indicator, a protocol label and dual status badges.